**CA revocation has no grace period (Claude Enterprise MCP tunnels)**

CA revocation is the action an Owner takes under **Certificates** on an MCP tunnel's page in claude.ai to retire a certificate authority (CA). It takes effect at once. Any install of the tunnel that still uses the revoked CA has its requests fail immediately. The failures continue until one of two things happens: an Owner adds that CA to the tunnel again, or you replace it. For this reason, the CA replacement procedures delay revocation until a tool-call test has passed.